**Q: Any way to limit which sites Claude searches or fetches, or how many times? Swift, Claude for Foundation Models.**

Yes to both. In Claude for Foundation Models (beta, for the OS 27 betas), the server-side tools `.webSearch` and `.webFetch`, which run on Anthropic's infrastructure, accept a `domains:` filter and an optional `maxUses`.

The `domains:` filter takes one of three values:

- `.unrestricted`, which is the default
- `.allowing([...])`, with a list of domains to allow
- `.blocking([...])`, with a list of domains to block

You set these options on the tools in the model's `serverTools:` array. This model caps web search with `maxUses` and leaves the domain filter at its default:

```swift
let model = ClaudeLanguageModel(
  name: .sonnet5,
  auth: auth,
  serverTools: [
    .webSearch(maxUses: 5),
    .codeExecution,
  ]
)
```